**I sent `user.interrupt` to my Managed Agents session and it's still running. I assumed an interrupt kills the work immediately. Did my call fail?**

That alone is no sign of failure. In Claude Managed Agents, `user.interrupt` is not an instant stop. After you send it, the session carries on until it reaches a safe boundary, and only then goes idle. A client that treats the return of `events.send()` as proof that the agent has stopped will act too early. Keep consuming the session's event stream, and consider the interrupt finished when you see `session.status_terminated`, or a `session.status_idle` event whose `stop_reason.type` is something other than `requires_action` (the value that means the agent is waiting on your client).